**Decision guide: choosing a Firecrawl command in Claude Code**

The Firecrawl plugin for Claude Code can scrape single pages, crawl entire sites, map site structures and search the web, and it includes an AI agent that gathers data autonomously. Each has its own slash command, and the choice follows from what you already know and what you want back.

**You need the content of one page.** Choose `/firecrawl:scrape`. It extracts a single webpage as clean markdown.

**You need content from all of a website.** Choose `/firecrawl:crawl`, which crawls the entire website and extracts its content.

**You want to learn which addresses a site contains.** The command for this is `/firecrawl:map`. Mapping discovers all URLs on a site.

**You want to look something up on the web.** Run `/firecrawl:search`, which searches the web and returns scraped results.

**You can describe the data but have no URLs for it.** This case suits `/firecrawl:agent`, the plugin's AI agent for autonomous multi-source data gathering. You explain in plain language what you need, and the agent locates it, navigates to it and extracts it across multiple websites without being given any addresses.

According to the plugin's marketplace listing, its scraping, crawling, mapping and search all come with three features built in: automatic JavaScript rendering, anti-bot handling and proxy rotation.